**`stop_details` in the Anthropic Python SDK beta types**

`stop_details` became a union in the beta types of the Anthropic Python SDK with version 2.25.0 (2026-12-22), meaning the value can be one of several types. The release also added `schema_enforcement_failed` to the beta `stop_details` types. Because the value is no longer always a refusal, Python code has to check its type before reading a refusal's fields. The change arrived together with support for resumption and server timeouts.